**Browser use and image presence**

Browser use on the Claude API interacts with prompt caching through its screenshots: whether they are present affects the messages cache. The prompt cache is a prefix hierarchy ordered `tools` → `system` → `messages`, and messages is its last level. Toggling images between present and absent, in either direction, invalidates that messages level. A browser use conversation that moves from containing no images to containing a screenshot has made such a toggle, and so has one that drops all its images.